**How to print a Claude response as it streams in Go**

The Anthropic Go SDK streams a Messages API response through `client.Messages.NewStreaming`. It takes a context and an `anthropic.MessageNewParams` value, and it returns a stream that delivers events one at a time. This example asks `claude-opus-5-6` for a haiku and prints the text as it arrives.

```go
stream := client.Messages.NewStreaming(context.Background(), anthropic.MessageNewParams{
    Model:     "claude-opus-5-6",
    MaxTokens: 64000,
    Messages: []anthropic.MessageParam{
        anthropic.NewUserMessage(anthropic.NewTextBlock("Write a haiku")),
    },
})
defer stream.Close()

for stream.Next() {
    event := stream.Current()
    switch eventVariant := event.AsAny().(type) {
    case anthropic.ContentBlockDeltaEvent:
        switch deltaVariant := eventVariant.Delta.AsAny().(type) {
        case anthropic.TextDelta:
            fmt.Print(deltaVariant.Text)
        }
    }
}
if err := stream.Err(); err != nil {
    log.Fatal(err)
}
```

1. **Open the stream and schedule its cleanup.** Write `defer stream.Close()` on the line directly after the call that creates the stream.
2. **Advance through the events.** `stream.Next()` is the loop condition, and `stream.Current()` hands back the event for that iteration.
3. **Find the content deltas.** A delta is an incremental piece of a content block. The outer type switch on `event.AsAny()` selects `anthropic.ContentBlockDeltaEvent`.
4. **Find the text inside the delta.** The inner type switch on `eventVariant.Delta.AsAny()` selects `anthropic.TextDelta`, whose `Text` field is the string to print.
5. **Check for failure.** Once the loop is over, call `stream.Err()` and handle a non-nil result.

Both switches are needed for printing text, because they ask different questions. The first asks what kind of event arrived, and the second asks what kind of delta that event carries. Events that match neither case pass through the loop without printing anything.